The beta header requirement for fallback credit can be met in four ways on the Claude API, Claude Platform on AWS, Claude Models on Google Cloud (Anthropic managed) and Microsoft Foundry:

- `fallback-credit-2026-07-01`
- `server-side-fallback-2026-07-01`
- `fallback-credit-2026-06-01`
- `server-side-fallback-2026-06-01`

These are alternatives, so one of them is enough. Fallback credit is the Messages API beta in which a refusal returns a token that lowers the cost of a retry on another model. The four-way choice is specific to these four platforms.